**How Claude prepares to work more independently on a briefing**

Running with more independence and returning a result that is closer to finished is easier when Claude settles details up front. For a daily briefing, that can mean questions about format, timeframe or the most important channels, although Claude does not necessarily ask them every time. A plan follows, and you can look it over in the sidebar. This is what to expect after sending your first prompt in Cowork, Claude's workspace for connected tools.